**Will `ant --debug` expose the key now that it's a bearer token?**

*Our CI runs `ant` with `--debug`. The old log masked `X-Api-Key`. If the key moves to a different header, does the masking follow it?*

It does. The `ant` CLI for Claude API version `2026-10-21` (version 2.0.0) still redacts the key in the `--debug` request log. Only the header line is different:

```text
# Before
X-Api-Key: <REDACTED>

# After
Authorization: Bearer <REDACTED>
```

The new line reflects what goes over the wire, because this release sends the API key as a bearer token in `Authorization`. Both ways of supplying a key are covered: the `ANTHROPIC_API_KEY` environment variable and a key piped to `--api-key-stdin`.